A junior engineer in her first month on a reliability team and her company's chief technology officer both want to know how their systems are behaving, but neither wants to learn a specialist's query syntax first. Grafana Labs built a tool meant for both of them. Grafana Assistant is a multi-agent assistant that lets teams of all experience levels, from CTOs to junior Site Reliability Engineers (SREs), work with observability data through natural language conversations. Observability here means analyzing and understanding the large volume of data points that systems produce each day. Grafana Labs, a medium-sized software company based in North America, powers the assistant with Claude through the Claude Platform. Each of them would ask a question in ordinary words.